A logistics company has exactly one outbound proxy, and Devraj, its network administrator, has been asking analysts to type the address into their system settings by hand before they use Claude.

The managed configuration key `egressProxyUrl` in Claude Desktop on 3P (version 1.44121.1 or later) replaces that chore. Its value is an `http://` or `https://` proxy URL:

```json
{
  "egressProxyUrl": "http://proxy.example.com:8080"
}
```

The app sends its own traffic through that proxy. The agent, which is the Claude Code engine that runs sessions, receives the address as `HTTPS_PROXY` and `HTTP_PROXY` in every session on the device. On macOS and Windows, commands in the sandboxed shell, such as `curl` or `pip`, get the same variables. Loopback and `.local` hosts are the exception: they still connect directly, so a test server on an analyst's own machine is not reached through the proxy.